**Does changing `speed` on a Claude API request affect prompt caching?**

Yes. A `speed` change invalidates the system cache and the messages cache, and only the tools cache survives. The prompt cache is tiered as tools, then system, then messages, and `speed` acts at the system tier, so that tier and the one below it are lost. Three other changes have exactly the same cost: editing the content of the top-level system prompt, toggling web search, and toggling citations. If you have a large cached system prompt or a long cached conversation, any one of these four changes means both must be rebuilt, with only the tool definitions still cached.